**`command` and `extensionToLanguage` in a Claude Code plugin's `lspServers` config**

`command` and `extensionToLanguage` are the two required fields of every server config under `lspServers` in a Claude Code plugin. `command` names the language server binary. It can't contain spaces unless the value starts with `/`, so arguments belong in `args`. `extensionToLanguage` maps file extensions to LSP language IDs, needs at least one entry, and uses keys that begin with a dot. Each config is a strict object, which means an unknown key fails validation.

```json
"go": {
  "command": "gopls",
  "args": ["serve"],
  "extensionToLanguage": { ".go": "go" }
}
```